A developer on an event-ticketing site is piecing together a Helm configuration file from a colleague's snippets so that Claude can reach the seating MCP server. She would rather start from the chart's real defaults.

The Anthropic Helm chart for MCP tunnels on Claude Platform (research preview) is published in an OCI registry, and `helm show values` prints its default values. This command writes the defaults for version 2.1.0 to `values.yaml`:

```bash
helm show values \
  oci://us-docker.pkg.dev/anthropic-public-registry/charts/mcp-tunnel \
  --version 2.1.0 > values.yaml
```

She then edits the file. For programmatic access through Workload Identity Federation, that means setting the `api.wif.*` keys to her federation rule ID and organization ID, and adding an entry under `gateway.config.routes` for each upstream MCP server, including the seating one.